**Can Anthropic staff read what our people type into Claude Desktop on Claude for Government?**

No. In Claude Desktop on Claude for Government, chat transcripts are stored on the user's own workstation. When someone sends a message, the inference request (the call that asks the model for a response) travels through the Claude for Government service to the model endpoint, but it is not retained afterward. The service also does not log request or response bodies, so Anthropic cannot view these conversations. This answer covers the desktop application only. Conversations held in Claude for Government Web, the web app, have their own separate records guidance, so check that if your agency also uses the web app.